Samuel, a solutions architect, is sketching an assistant for a property management firm. Tenants send repair requests, lease questions and noise complaints. His first sketch pushes every message through all three handlers and merges whatever comes back, which looks wasteful to him.

A routing workflow gives him a cleaner structure. Its general architecture has four parts:

1. The user provides input.
2. A router, the component that decides the request's type, categorizes it. The router is usually Claude.
3. The input is forwarded to exactly one specialized pipeline.
4. Each pipeline has its own workflow, prompts or tools.

Under this design, "the kitchen tap is leaking" is categorized as a repair and goes only to the repair pipeline. The lease and complaint pipelines are not run for that message, so Samuel has nothing to merge.